Anthropic maintains four compliance credentials for its commercial products, a group that includes Claude for Work and the Anthropic API. They are a HIPAA-ready configuration, for which a BAA is available; ISO 27001:2022, which concerns Information Security Management; ISO/IEC 42001:2023, which concerns AI Management Systems; and SOC 2, held as both Type I and Type II. Anthropic presents these credentials as part of its commitment to the safety and security of users' information. The list is stated for commercial offerings, while consumer plans such as Claude Free, Pro and Max are addressed separately.